A SPIRE Server BundlePublisher plugin handles the first half of automated key updates for an Anthropic federation issuer that uses an inline JSON Web Key Set (JWKS) and exposes no public discovery endpoint. Configured as `aws_s3`, `gcp_cloudstorage` or `k8s_configmap` with the setting below, it pushes SPIRE's JWT signing keys to external storage at every rotation.

```text
format = "jwks"
```

The second half is yours: update the issuer's inline keys through Anthropic's Admin API so that SPIRE workloads can keep authenticating to the Claude API.